A corporate trainer asks his team's programmer for two features in their Windows workshop app: splitting attendees into smaller groups that can call for help, and handing out worksheets during the call. The programmer has to find the matching types.

The Zoom Video SDK for Windows has classes for subsessions and for file transfer. The Windows API reference in the partner-built Zoom plugin, in Anthropic's knowledge-work-plugins repository, lists four subsession classes: `ISubSessionKit` (subsession kit), `ISubSessionUser` (subsession user), `ISubSessionUserHelpRequestHandler` (help request handler) and `IZoomVideoSDKSubSessionParticipant` (subsession participant). Three of these begin with `ISubSession`, and only the participant class carries the `IZoomVideoSDK` prefix.

For the worksheets, the file transfer classes are `IZoomVideoSDKFileTransferBaseInfo` for base info about a transfer, `IZoomVideoSDKSendFile` as the send file interface, and `IZoomVideoSDKReceiveFile` as the receive file interface.